A device administrator wants to stop Claude Desktop from updating itself and would like to manage that from the Claude apps gateway. He pastes his whole device-management profile into `gateway.yaml`, including `bootstrapUrl`, and the gateway refuses to boot.

Claude Desktop settings go in the optional `desktop` block, placed alongside `cli` in a policy. They are written as flat key names taken from Claude Desktop's managed configuration reference:

```yaml
managed:
  policies:
    - match: {}
      cli:
        availableModels: [claude-sonnet-4-6]
      desktop:
        disableAutoUpdates: true
```

The boot failure comes from `bootstrapUrl`. Claude Desktop reads some keys only from MDM (mobile device management) or local files, and the gateway rejects those keys at boot. He removes `bootstrapUrl` from the block and keeps it in Claude Desktop's managed configuration, where it points at `<listen.public_url>/user/bootstrap`.